# Triage notes: Claude Code mod messages to fix, leave alone, or watch

Claude Code writes a line when something unusual happens to a mod or to one of its hooks, the functions a mod runs on events. Not every line calls for a code change.

## Leave alone

`its session.start ran again in a fresh copy` needs no fix. Claude Code loaded the mod's module again, for instance after replacing a crashed hooks worker (the thread installed mods share), and the new copy ran its `session.start` hook. The `$.prompt.submit`, `$.command.run`, or `$.agent.spawn` call named in the line had been made already, so it resolved with its original result, and the remainder of the hook ran as usual. Versions before v2.1.292 behaved differently: the call ran a second time, producing a doubled prompt, command run, or subagent.

A `call refused` or `result withheld` line means a value couldn't be copied to or from a hook that checks an action, such as `tool.call`. When the line includes `could not be given its argument`, the hook never ran, and you leave it as it is.

## Fix

The same two lines can instead include `is not plain data: nesting deeper than 28000 levels`. Here the values your hook returns or passes on are nested too deeply, and you reduce that nesting.

## Watch the timing

`reload failed, the previous version stays loaded: <reason>` can look harmless, since the mod goes on running its last working version. That holds until Claude Code next reloads all plugins, which `/reload-plugins` does. If the change still fails to load at that point, the last working version unloads as well, so deal with the stated reason first.